To make a plugin something people can add on claude.ai and in Cowork, and have it arrive in their Claude Code by way of their account, submit it to Anthropic's directory. Availability depends on review: the plugin can be added only after it passes. This differs from the other two ways of sharing a Claude Code plugin, which are sending the directory or a `.zip` to a few people and listing it in your own marketplace.